**We have one Agent Skill holding schemas for sales, finance, and marketing. Since Claude is smart enough to ignore what's irrelevant, can't it all stay in SKILL.md?**

Splitting it is the better choice, because once Claude loads `SKILL.md`, the Skill's main instruction file, every token in it competes with conversation history and other context. For a Skill spanning several domains, use domain-specific organization: divide the content by domain so that Claude can avoid loading material unrelated to the request.

Consider a user who asks about sales metrics. Claude needs only the sales-related schemas to answer, and the finance and marketing data can stay unread. Organizing the Skill this way keeps token usage low and keeps the context focused on the question at hand.